**Nested skill loading under `~/.claude/plugins` in Claude Code**

Nested skill loading in Claude Code changed in version 2.1.321, released November 9, 2026. The change concerned `.claude/skills` folders that sit inside `~/.claude/plugins`. Earlier, such folders loaded when Claude worked on files there. After 2.1.321, working on files in that location no longer loads those nested `.claude/skills` folders.